**Q: Claude Code told me "Usage credits required for 1M context." I turned usage credits on without closing anything, but my session still acts like they're off. What am I missing?**

Restart Claude Code. Usage credits that you turn on in the middle of a session take effect after a restart. Claude Code 2.1.268 (September 10, 2026) updated the "Usage credits required for 1M context" message to say exactly this, so on that version or later the message itself tells you about the restart. Quit Claude Code and start it again, and the usage credits you enabled mid-session will then be in effect.